In a chess-coaching app, Claude passes annotated games to a `save_game` tool through a hand-written Python loop. The author assumes that any input which parses into a dict is good, and one day `moves` arrives missing.

Because the tool sets `eager_input_streaming: true`, the Claude API streams its input without validating it, and a manual loop has no helper doing the check. In Python the loop validates with a pydantic model or explicit type checks:

```python
def valid(data):
    return (isinstance(data, dict)
            and isinstance(data.get("title"), str)
            and isinstance(data.get("moves"), list))

ok = valid(block.input)
```

The TypeScript equivalent is `schema.safeParse(block.input)`.

Input that parses but fails the schema is treated exactly like invalid JSON. The tool is not run, and because the loop still holds the `tool_use` block, it returns the raw text to Claude in a `tool_result` with `is_error: true` so that Claude can retry.